A product designer follows her team's old checklist for pushing design work out of Claude Code. Step one is a login command that no longer exists, and the last step mentions a destination she can't find.

The checklist was written for standalone Claude Design, which had closed by the time of Claude Code 2.1.349 (December 16, 2026). For that reason, the release removed three commands: `/design-login`, `/design consent` and `/design revoke`. It kept `/design-sync` but changed it to publish only to Design System artifacts.

She deletes the login, consent and revoke steps from the checklist and leaves the publishing step:

```
/design-sync
```

Next to it she notes that, on 2.1.349 and later, a Design System artifact is the only place this command publishes to.